Members of a climbing gym keep telling Luis, the front-desk manager, that the website chatbot got stuck when they asked about guest passes. He suspects there are other gaps, but reading hundreds of chats and phone calls by hand isn't realistic.

The gym's bot is a Chatbase agent, and the Chatbase MCP server gives Claude a path to fix wrong answers. Claude can search and export conversations and call transcripts, and find the questions the Chatbase AI agent could not answer. It can then add or edit knowledge sources, the material the agent learns from, in the form of links, text or Q&A, and retrain the agent. Luis might ask Claude to find the unanswered questions, add a Q&A entry about guest passes, and retrain. Export is off by default, so he would need to turn it on before Claude can export transcripts.